**Does `blockedMarketplaces` on devices still keep hooks off SSH hosts?**

*Q: We've had `blockedMarketplaces` in our device settings for a while, and no plugin hooks have ever reached our SSH hosts. I figure we're covered?*

A: Only on older versions. Before Claude Desktop 19.56994.0, a device key such as `pluginConfigs`, `blockedMarketplaces`, or `disableSideloadFlags` prevents Claude Desktop from copying any plugin's hooks. Starting with 19.56994.0, Claude Desktop can copy the hooks that Claude Code runs on the device to the host of an SSH remote session, even when one of those keys is set.

If those keys are what keeps all plugin hooks off your hosts, add `allowManagedHooksOnly` or `disableAllHooks` to your Claude Code managed settings before the devices update to 19.56994.0 or later.